# Design note: keeping a Claude Code artifact light

**Context.** We ask Claude Code to publish investigation reports as artifacts, which are interactive web pages hosted on claude.ai. This note records how we want those pages built.

**Token cost.** Claude generates an artifact with output tokens, just as it does any other response, and a styled page takes more tokens than the same content printed as terminal text. The main contributors are inline CSS, the JavaScript behind interactive controls, and above all images embedded as data URIs (image data written into the page itself).

**Decisions on content.**

- Diagrams are drawn in SVG, or in HTML and CSS, in preference to embedded raster images.
- Interactivity that readers don't need is left out.
- Large datasets are summarized on the page and not inlined in full.

**Size limit.** Avoiding raster images also helps at publish time. A rendered artifact must be 23 MiB or smaller, anything over 16 MiB requires Claude Code v2.1.348 or later, and big embedded images are what usually makes a publish fail for size.

**Libraries and fonts.** Artifacts run under a strict Content Security Policy (CSP). Scripts may load only from cdnjs, unpkg, Plotly, jQuery, Tailwind, and selected jsDelivr paths such as `/npm/`, six public CDN hosts in all. We choose any charting library from those hosts and take typefaces from Google Fonts, which the CSP permits.

**Exports.** Some reports generate a file for readers to keep. For people to save a file that the page generates, Claude declares the downloads capability for that artifact.